Pooled group budgets are a Claude apps gateway feature added in Claude Code 2.1.316. A pooled budget is a single monthly budget that the members of a group share. It applies on top of each member's own limit rather than replacing it. Admins set it with `pooled_budget` on the spend limits admin API.